The internal-organization route to Enterprise Frontier Safeguards (EFS), which is in beta, is intended for companies that serve Claude to customers of their own. It brings EFS to the separate organization where such a company's staff use Claude. A company with no customers receiving Claude through it follows the standard setup of EFS on Claude Platform instead.